**Is a resource file the complete truth about the resource?** *I assumed `ant apply` resets anything missing from the YAML, so the live resource always mirrors my file exactly.*

Not exactly. A missing field in a file for `ant apply`, the `ant` CLI command that manages Claude API resources as code, falls into one of three cases:

- You set the field earlier and then deleted it, and the API allows clearing it: the field is cleared on the resource.
- You deleted it, but the API can't clear it: the current value remains.
- You never set it: the current value remains.

To see what an update will change before it happens, run `ant apply --dry-run`, which prints a field-by-field diff of each update and exits without changing anything.